**Data controls API: ownership proof and approval come first**

The data controls API (beta) rejects an attempt to set an end customer's own key or bucket with a 400 error until two conditions are met. The end customer has to prove ownership of the Google Cloud project where the key or bucket lives, and Anthropic has to approve that end customer. Both apply to platforms offering Enterprise Frontier Safeguards (EFS), in beta, on Claude Models on Google Cloud (Google managed), where these settings are stored on the customer's user profile.